# Troubleshooting: the self-hosted Claude Managed Agents server doesn't start on 0.20.0

**Symptom:** You upgraded self-hosted Claude Managed Agents from 0.17.0 or earlier to 0.20.0, and the server refuses to start. Check these authentication and address settings.

**Everyone is an administrator.** Startup fails when `admin` goes to all callers, whether through `default_role` or a group pattern such as `*`. Grant `admin` to named groups only. Expect callers moved to a lower role to see just the resources they created.

**The sample key is still configured.** The placeholder `<pick-a-strong-server-api-key>` is publicly known, and 0.20.0 won't run with it as the server API key. Replace it.

**An address uses plain HTTP.** An `issuer_url` (your identity issuer's address) that begins with `http://` blocks startup, so move the issuer to HTTPS. A secret manager address has the same rule: switch it to `https://`, and look in variables such as `AWS_ENDPOINT_URL` too.

**The issuer is shared.** With an issuer that other organizations also use, such as Google or GitHub Actions, limit who gets a role. Without that limit, the server might not start, or strangers might be able to sign in.

**An `@` follows the host (upgrades from 0.16.0 or earlier).** The fix depends on where the character appears:

| Location | Fix |
| --- | --- |
| Server's `ANTHROPIC_BASE_URL`, AWS endpoint, or credential profile's `base_url` | Write `%40` in place of `@` |
| `issuer_url` | Ask your identity provider for an address without an `@` |

**Related check:** if a service of yours verifies agent tokens, update its rules for the new claims. An unchanged deny rule on `sub` lets tokens through.